**Odd one: our computer use agent on Claude Fable 5.2 runs on Amazon Bedrock but gets a 400 on the Claude API. Why the split?**

Check your `tools` array for an entry of type `computer_20251124`. On Claude Fable 5.2, that tool type returns a 400 error on every platform except Amazon Bedrock, which matches what you're seeing. Claude Fable 5 accepts `computer_20251124` with its beta header, so code carried over from that model often still declares it.

The fix is to declare the computer use toolset, `computer_toolset_20260801`, instead of `computer_20251124`. Make that change for the Claude API and for any other platform besides Amazon Bedrock where you run `claude-fable-5-2`.